Sam is building a support chat in TypeScript on Claude Platform on AWS. He groups related messages with a home-made scheme, and he has heard that Anthropic's SDK now has something in this area that he should evaluate first.

The feature to look at is message threads. Version 1.1.0 of the AWS SDK package in the anthropic-sdk-typescript repository, released on 2026-10-22, added API support for message threads.

Sam needs 1.1.0 or later to try them. His project is on 0.8.0, so the upgrade crosses two notable releases. Version 0.9.0 (2026-10-20) began requiring `@anthropic-ai/sdk` 0.136.0 or later, and version 1.0.0 (2026-10-21) added support for API version 2026-10-21, which was marked as a breaking change.